Adaptive thinking leaves the amount of thinking to the model, while the developer steers it with the effort parameter. For Claude Fable 5.2 this mode is always on, and effort defaults to `high` on the Claude API. It differs from extended thinking, the manual mode based on `budget_tokens`, which belongs to earlier Claude models.